An open-source maintainer likes having Claude Code's Remote Control connect by itself at the start of each interactive session, so she commits the switch to the project's `.claude/settings.json` for all contributors. They report that sessions still don't connect.

The setting she used, `remoteControlAtStartup`, may sit in any settings file, but its two values aren't treated alike. Claude Code disregards `true` in project settings and in local settings (`.claude/settings.local.json`). A repository is therefore able to turn auto-connect off for its checkout and unable to turn it on. This does work from the repository:

```json
{
  "remoteControlAtStartup": false
}
```

Contributors who want auto-connect can set `true` in their own `~/.claude/settings.json`. Anyone puzzled by their current behavior should also check `~/.claude.json`, because Claude Code still reads a value that older versions left in that file.